**Q: I've run our Claude rollout for a while now. My understanding is that Anthropic pitches unified Claude as a win for admins as well as for end users. Is that accurate?**

It is. In presenting the webinar "Unified Claude: Security and admins Q&A session", Anthropic takes the position that one unified Claude, the experience organizations migrate to before the separate chat and Cowork experience is deprecated, benefits both groups. For teams and end users, Anthropic says it is simpler and makes Claude easier to use for work. For admins, the claim is that it is easier to govern and simplifies the governance experience. These are Anthropic's own claims, and the on-demand session sets out to explain the reasons behind them.